**When the setting can't be turned on**

An administrator reads that Enterprise members can now start a chat and let Claude finish file work in the same conversation. She tries to enable it for her organization, which is already set up with zero data retention (ZDR), and finds that she can't.

That is a current limitation of the new unified Claude experience, shown in admin settings as Chat and Cowork unified. It isn't available to organizations with any of these:

- zero data retention
- the HIPAA-ready configuration
- customer-managed encryption keys (CMEK)

Admins in these organizations can't turn on Chat and Cowork unified, and members keep using chat and Cowork as they do today. HIPAA support is expected after general availability, and CMEK support is planned for a later release. Her rollout plan should continue with chat and Cowork as separate products.